Before approving a new tool, a platform engineer named Hollis asks one question of it: how much of our scheduler can it actually reach? Her hospital supply company runs its nightly jobs on Apache Airflow, and she has seen integrations that expose only a handful of operations and leave her to do the rest by hand.

For the Data Engineering plugin, listed in the Claude plugin marketplace, the answer is an included MCP server that gives full access to the Airflow REST API, the programmatic interface to Airflow. The server comes as part of the plugin, alongside its more than 30 specialized skills and an integrated `af` CLI tool for terminal work. Since the access is described as full, Hollis can evaluate the plugin against the whole Airflow REST API instead of a short list of supported calls.